To have Anthropic tell your systems when something happens to your Claude API organization, such as an encryption key ceasing to work, give it a URL to send events to. You can set up and maintain that URL with Admin API requests under `/v1/organizations/webhooks`. The Claude Console is an alternative, though only for some event types. The registered URL is called an organization webhook endpoint, and the feature, organization webhooks, is a Claude API beta identified by the header value `webhooks-2026-10-07`.